**Why does my Claude Sonnet 5 coding agent use tokens differently in chat than in background jobs?**

*Same model, same repo. In one product a user hands off a task once and walks away. In the other they chat back and forth with the agent. The token counts don't match. Is something broken?*

A gap like that is not necessarily a fault. On Claude Sonnet 5, both token usage and behavior can vary with the shape of the coding product. Your first product is an autonomous, asynchronous agent, which receives a single user turn. Your second is an interactive, synchronous agent, which receives multiple user turns. The two can consume tokens and act differently on the same model, so numbers from one may not describe the other.